To fetch the files of a finished Zoom cloud recording, a handler needs each file's `download_url`, `file_type` (for example `MP4` or `TRANSCRIPT`) and `file_size`; entries may also have `id`, `meeting_id`, `recording_start`, `recording_end` and `status`. A shorter sample entry looks like this:

```json
{
  "id": "file124",
  "file_type": "TRANSCRIPT",
  "file_size": 52428800,
  "download_url": "https://zoom.us/rec/download/..."
}
```

These entries form the `recording_files` array, which sits next to `total_size`, `recording_count` and the meeting fields `id`, `uuid`, `host_id`, `topic`, `start_time` and `duration`. The Claude Zoom plugin's WebSockets event reference gives this as the payload object of `recording.completed`.